**500 errors in Claude for M365**

A 500 or other server error in the Claude for M365 Office add-ins, connected through a third-party platform, means the LLM gateway or cloud provider encountered an internal error. Check the gateway logs for upstream provider errors. For LiteLLM, an example command is:

```
docker logs litellm
```

Try the request again, and contact the IT admin if the issue persists.